A developer checking which tool names the Model Context Protocol (MCP) permits today should rely on the current MCP specification and its changelog, which are authoritative. The accepted design for the naming format is recorded in SEP-986, "Specify Format for Tool Names", a Final, Standards Track proposal that kentcdodds authored and that dates from 2025-07-16. SEP-986 shows the design at acceptance and leaves out any protocol changes that came after finalization.